Ferry timetables are scanned, sent to Claude for row positions, and shown on a harbor kiosk that stores each position as a fraction of page height. The developer read that Claude perceives a 924×1316 image and divided by 1316, so every row highlight lands a little high.

The extra 9 pixels are padding. Claude pads every image, resized or not, along its bottom and right edges until each dimension reaches the next multiple of 28 pixels, which is how a 924×1307 resized scan becomes 924×1316. That strip is empty, and the timetable occupies only the 924×1307 region. Dividing by the padded dimensions scales every coordinate by a small amount, so normalize or rescale with the resized dimensions, as in this Python:

```python
resized_w, resized_h = 924, 1307  # resized size, before padding
x_fraction = x / resized_w
y_fraction = y / resized_h
```